Restored schedules need to be paused before you start a self-hosted Claude Managed Agents server from a backup. A restore reverses the pauses and archives that were applied to scheduled deployments (agents run at set times) after the backup was taken. Deployments you had deliberately stopped can therefore become active again, so the order matters: restore, pause the restored schedules, and only then start a server.